# Refuse, change, retry, answer, or withhold: choosing what a `tool.call` hook does

In a Claude Code mod, a `tool.call` hook is a JavaScript function that runs when Claude Code is about to use a tool. It receives the event `e` and a function `next`, which leads to the permission check and the tool. Pick the action by the outcome you want.

| Goal | What the hook does | Does the tool run? |
|---|---|---|
| Stop the call | Returns `{ deny: '...' }` without calling `next` | No |
| Run it with different arguments | Passes changed arguments to `next` | Subject to the permission check |
| Try again after a failure | Calls `next(e)` again | It can run a second time |
| Supply the outcome yourself | Returns an object with a `result` field, without calling `next` | No |
| Keep the output from Claude | Returns `{ deny: reason }` after `await next(e)` | It may already have run |

**Stopping** shows no permission prompt. Since Claude reads the `deny` text, phrase it as an instruction Claude can act on.

**Retrying** fits a hook that sees `isError` on the first result; it can run the tool again and return the second result.

**Answering** also skips the permission prompt. Whatever you put in `result` is all Claude learns about what happened. For a built-in tool, match the shape that tool's own result has in the types for your build.

**Withholding** replaces what `next` returned with your reason. It reverses nothing: if the tool ran, its effects stay and only the result is kept from Claude. When the tool ran and succeeded, the reason comes after a note such as `Bash ran, and a plugin withheld its result:`.

The two uses of `deny` differ only in timing, so preventing an action requires returning before `next` is called.